**From a customer email to a ready-to-review quote**

Turning an email from a customer into a quote that is ready for review is one of four example tasks given on a Claude marketplace listing. The other three are finding out what needs attention, checking who owes the business money, and planning upcoming work. All four are uses that the listing suggests for the Jobber plugin, which supplies Claude with business context from the user's Jobber account.